**Troubleshooting: "XML parsing error: mismatched tag" when reading a judge's verdict**

*Setting.* The Python notebook of the Claude Cookbook guide "Retrieval augmented generation" (July 2, 2024) scores a retrieval augmented generation (RAG) system on 100 questions. An LLM judge, Claude 3.5 Sonnet in the recorded run, compares each answer from Claude 3 Haiku with a reference answer. Its reply is `<content><explanation>...</explanation><is_correct>true</is_correct></content>`, or the same with `false`, and that reply is parsed as XML.

*Symptom.* Two questions among numbers 11 to 20 logged errors:

```
ERROR:root:XML parsing error: mismatched tag: line 13, column 2
ERROR:root:XML parsing error: mismatched tag: line 9, column 182
```

Running accuracy was 1.0000 after 10 questions and 0.9000 after 20, even though the judge had written `<is_correct>true</is_correct>` on every question from 11 to 20.

*What the two questions shared.* Both concerned prompting Claude with XML tags. The answers explained that tags can be combined with other prompt engineering techniques, for instance multishot prompting (showing examples) inside `<examples>` tags and chain of thought (step-by-step reasoning) with `<thinking>` and `<answer>` tags, to build "super-structured, high-performance prompts". In its explanation the judge quoted those tag names literally:

```
3. Mentions chain of thought using <thinking> and <answer> tags
```

An XML parser treats such a quotation as an opening tag that is never closed. A score of 0.9000 means 18 of 20, a shortfall of two that equals the number of logged errors.

*What to check.* When reported accuracy falls, search the log for parsing errors and read the raw verdict text on those questions before blaming retrieval or generation. Questions whose subject is XML tags deserve the first look.